**Month-end close is coming and accounting wants our internal Claude spend records matched against what Anthropic billed. What should I pull?**

Cost reconciliation is one of the intended uses of the Usage and Cost API: it lets finance and accounting teams match internal records with Anthropic billing. Cost data comes from `/v1/organizations/cost_report`.

For the token side, `/v1/organizations/usage_report/messages` gives precise token counts and usage patterns, so you aren't relying solely on counting tokens from individual responses. This API is legacy, is supported for Claude Console organizations, and requires Admin API credentials. If you're building the reconciliation job from scratch, the recommended choice is the Usage and Cost Analytics API, which is in beta.